**Lab exercise: follow a page token by hand**

*Objective:* retrieve a full month from the usage endpoint of Claude's legacy Usage and Cost API using cURL. You need a Claude Console organization and an Admin API key in `$ANTHROPIC_ADMIN_KEY`.

**Step 1.** Send the opening request.

```bash
curl "https://api.anthropic.com/v1/organizations/usage_report/messages?starting_at=2025-01-01T00:00:00Z&ending_at=2025-01-31T00:00:00Z&limit=7" \
  -H "anthropic-version: 2026-10-21" \
  -H "x-api-key: $ANTHROPIC_ADMIN_KEY"
```

**Step 2.** Find `has_more` and `next_page` in the response. Suppose they read `true` and `page_xyz...`.

**Step 3.** Repeat the call with the same `starting_at`, `ending_at` and `limit=7`, and add the token under the name `page`.

```bash
curl "https://api.anthropic.com/v1/organizations/usage_report/messages?starting_at=2025-01-01T00:00:00Z&ending_at=2025-01-31T00:00:00Z&limit=7&page=page_xyz..." \
  -H "anthropic-version: 2026-10-21" \
  -H "x-api-key: $ANTHROPIC_ADMIN_KEY"
```

**Step 4.** Swap in each new `next_page` value and continue until a response has `has_more` set to `false`.

**Check your understanding**

*The token came back as `next_page`. What is it called in the request?* It is sent as the `page` query parameter.

*Would the procedure differ for `/v1/organizations/cost_report`?* No. Both endpoints page in the same way.

*You sent several requests within one minute. Is that a problem?* No. Once per minute is the supported rate for sustained polling, but a brief faster burst is acceptable, and downloading paginated data is such a case. A dashboard that refreshes frequently is different, and it should serve cached results.

*Should a new project start on this API?* It is legacy. New integrations should use the Usage and Cost Analytics API, which is in beta.